`new AnthropicVertex()` with no arguments creates the client of `@anthropic-ai/vertex-sdk`, Anthropic's TypeScript/JavaScript library for the Claude API on Google Vertex AI. Constructed this way, the client reads two environment variables, `CLOUD_ML_REGION` and `ANTHROPIC_VERTEX_PROJECT_ID`. It also goes through the standard flow of `google-auth-library`.

```js
import { AnthropicVertex } from '@anthropic-ai/vertex-sdk';

const client = new AnthropicVertex();
```